Every call from a bicycle repair chain's quoting service resends the same labor-rate table and diagnostic checklist as prompt text. The developer would prefer to store that know-how once and refer to it by an identifier. Custom Agent Skills fit: a custom Skill is a directory with a `SKILL.md` file and optional scripts or reference files, which Claude loads on demand.

For the Claude API, the developer creates and uploads the Skill through the Skills API, the `/v1/skills` endpoints. The `SKILL.md` needs YAML frontmatter with two required fields:

```markdown
---
name: repair-quotes
description: Prepare bicycle repair quotes. Use when a customer asks what a repair costs.
---
```

After the upload, each Messages API request names the Skill by `type` and `skill_id` in `container.skills` and includes the code execution tool, since Skills run in its container.